A market researcher's agent opens dozens of long reports in a session. Once it has taken notes on a report, the full text just sits in the conversation and uses up tokens. Her workaround is to restart the agent after every few files.

Tool-result clearing on the Claude API fits this workload, since the reports can be fetched again. Clearing replaces tool results older than the last `keep` tool uses with placeholders, while the record that each call happened remains. The `keep` value sets how many of the most recent tool uses survive.

She should plan for the consequence: any file read that falls outside the surviving `keep` window is no longer in context. If `keep` were 3, only the results of the last three tool uses would survive a clearing, and the text of a report opened before them would be gone until the agent reads it again.